**Q: Building a cost calculator for Claude API options. Does pinning inference to the US change the price, and for which models?**

It does. When Anthropic introduced data residency controls on February 5, 2026, US-only inference was available at 1.1x pricing for models released after February 1, 2026. Data residency here means specifying where model inference runs, and the setting for it is the `inference_geo` parameter. For your calculator, apply the 1.1x multiplier when US-only inference is selected and the model's release date falls after that cutoff. Claude Opus 4.6 (launched February 5, 2026) and Claude Sonnet 4.6 (launched February 17, 2026) were both released after it, while Claude Opus 4.5, from November 24, 2025, came before it.